A cleanup script at a fashion-styling app flags unused cloud resources for deletion each month. This month it flags a Cloud Storage bucket and a Cloud KMS key that the team recently stopped naming in its Claude settings on Google Cloud's Agent Platform, and it proposes revoking their access grants too.

Both resources need an exemption. They were set for Enterprise Frontier Safeguards (EFS), which is in beta. After a key or bucket setting is replaced, removed or turned off, the old key or bucket has to keep working in Google Cloud, with the access that was granted, because Anthropic still needs it for the data already stored. Leaving the resource in place while removing the grant is not enough. To find the end date, the team retrieves the project's data controls and reads `expires_at` under `retired_keys` or `retired_buckets`.